During a cleanup of a genealogy research app built on the Claude API, a new maintainer finds the dated string `fallback-credit-2026-07-01` attached to requests and wants to delete it as leftover clutter. The app resends refused requests to a second model and passes along a token from the refusal to keep long family-history conversations from being paid for twice.

The string should stay. It is a beta header, the means by which Claude Platform gives access to experimental features and new model capabilities before they become part of the standard API. The token belongs to fallback credit, a Messages API feature that is in beta on select models and requires such a header. It goes on the first request and on the retry that carries `fallback_credit_token`. The maintainer can confirm the result in the retry's `usage.fallback_credit`, which looks like this when the credit applied:

```json
"fallback_credit": { "status": { "type": "redeemed" } }
```